Residents ask a town's zoning helper about fence heights and setbacks all day. Behind the scenes, the developer's code reads the same ordinance PDF, encodes it as base64 text and attaches it again for each question.

On Claude Platform, a PDF that gets reused belongs in the Files API. The developer uploads the ordinance, receives an identifier, and from then on points to it by `file_id` in the `document` content block. The same route suits anyone who wants to skip the overhead of base64 encoding, and it keeps request payloads small when the PDF is large.

Platform matters here. Amazon Bedrock and Claude Models on Google Cloud (Google managed) take base64 sources only, and on Microsoft Foundry a `file_id` source requires a Hosted on Anthropic deployment.